The Claude Compliance API activity `gitlab_configuration_deleted`, a `GitlabConfigurationDeleted` object, shows that an organization admin deleted a self-managed GitLab configuration. It is part of the feed returned by `GET /v1/compliance/activities`. The activity carries the required string `gitlab_configuration_id`, and it can also carry `display_name`, `hostname` and `port`, each of which is optional and may be null.

```
GET /v1/compliance/activities?activity_types[]=gitlab_configuration_deleted
```